Reauthorizing the Slack connector while you're away from your desk and using Claude Code's Remote Control takes a claude.ai link that you open in a browser. To obtain the link, reach a shell on the computer hosting the session, for instance through SSH, and pass the quoted connector name to the login subcommand:

```bash
claude mcp login "claude.ai Slack" --no-browser
```

Once the link is printed, the command is finished and exits, and the remaining approval happens on claude.ai. Other claude.ai connectors follow the same pattern with `claude mcp login` and their own names.